Dmitri streams Claude's replies into a live chat window and records which earlier thinking blocks were dropped or flagged. His code saves the list from the first event and never looks again, which can leave him with the wrong list.

When streaming from the beta Messages API (`POST /v1/messages`) with the header `anthropic-beta: thinking-binding-controls-2026-08-01`, the `input_transformations` array arrives in the `message_start` event. The array lists input blocks that were removed, or that failed a binding check and were left unchanged. A later `message_delta` event may send it again, and the client should then use the last copy. This matters after a mid-stream server-side model fallback, where a fallback model ends up serving the response: that copy lists the entries for the model that served it. Dmitri should overwrite his stored list whenever a `message_delta` event includes `input_transformations`.